Sharing her screen with a junior colleague, the lead developer of a pottery marketplace wants to click through making an encryption key for their Claude listing-polisher without missing a setting tucked out of sight.

For customer-managed encryption keys (CMEK) with Google Cloud KMS, they start on the Key management page of the Google Cloud console and open a key ring or create one. They click **Create key**, enter a name and set four options:

- **Protection level:** HSM
- **Key material:** Generated key
- **Purpose:** Symmetric encrypt/decrypt
- **Algorithm:** Google symmetric key

The tucked-away setting is the organization label. Under **Additional settings**, they click **Add label**, put `anthropic-org-<ORGANIZATION_UUID>` in **Key 1** and `true` in **Value 1**. The placeholder is their Anthropic organization ID in lowercase, without the `org_` prefix. Only then do they click **Create**.